**How to use your own connectors with Claude Tag in a Slack channel**

Anthropic announced personal connectors for Claude Tag (beta) on September 24, 2026. A personal connector is a tool that you have connected to your own Claude account, and Claude can use it for a request you make in a channel.

1. **Check what you have connected.** If a tool is connected to your Claude account, you can access it in the channel. That could be your calendar, your drive, your assigned CRM accounts or your staging deploys. There is nothing to install.
2. **Ask @Claude in the channel.** You can ask for things that only you can reach, such as a time that works on your calendar, your open deals or a plan only you can open.
3. **Answer Claude's first-time question.** When one of your requests needs one of your connectors, Claude asks you the first time and then uses it in the thread.
4. **Choose how the answer surfaces.** Review mode shows you each response before it posts. Auto mode posts automatically unless Claude determines there is sensitive content that needs your review.
5. **Keep the audience in mind.** Anything Claude posts is visible to everyone in the channel. That holds even for the closely supervised work that Anthropic says suits a channel relying solely on personal connectors, such as jointly drafting an RFP response from pricing or other sensitive sources that are not provisioned to the whole channel.
6. **Disconnect when you want.** You decide what Claude reaches and what the channel sees, the same as when you use your connectors in a direct message, and you can disconnect a connector at any time.